"Our most agentic Sonnet yet" is the phrase that opened one of Anthropic's model announcements in the claude.com changelog. The claim ranked the new release above every earlier Sonnet model on agentic ability as of that announcement. The model in question was Claude Sonnet 5. Developers who need its exact identifier use this model ID:

```
claude-sonnet-5
```